Could a museum's collections team use Claude Mythos 5 for both one-off label drafts and a longer cataloguing agent, spending little on the first and more on the second? Their deployment is Claude Models on Google Cloud (Anthropic managed), and the answer is yes. The effort parameter controls how many tokens Claude spends, and this platform offers it through the Messages API and Managed Agents for an identical set of eighteen models:

- Fable: Claude Fable 5.2, 5.1, 5
- Mythos: Claude Mythos 5.2, 5.1, 5
- Opus: Claude Opus 5.6, 5.5, 5, 4.8, 4.7, 4.6, 4.5
- Sonnet: Claude Sonnet 5.6, 5.5, 5, 4.6
- Haiku: Claude Haiku 5.5

Label requests carry `output_config.effort`. The agent takes `effort` on its model object. Setting both explicitly matters, since the two APIs' defaults differ for some models.